Input plus the output produced so far: that is what a developer pays when a Claude model stops an answer in progress and declines the request. Looking up the value of `stop_details.category` does not alter this result, since the category only decides billing for refusals that arrive before any output. Claude Platform's pricing calls this case a refusal partway through the response, and the rule holds on every platform.